**I heard `claude-ai` is a reserved name in Claude Code, so a skill called that won't load. Still the case?**

No. The reservation of the `claude-ai` name was made in Claude Code 2.1.282, and 2.1.283 reverted it. From 2.1.283, skills, commands and workflows with that name load again, and so do skills and prompts of that name supplied by MCP servers. Rules changed back as well: a rule written as `Skill(claude-ai:*)` is treated as an ordinary prefix rule. If a skill of yours named `claude-ai` stopped loading on 2.1.282, it loads on 2.1.283.